A changelog-translation tool for app studios must read each studio's GitHub activity. The developer can't decide whether the server address and the login details belong in one place.

In Claude Managed Agents (beta, header `anthropic-beta: managed-agents-2026-04-01`) they go in two. The MCP server, an external server the agent connects to by URL, is declared on the agent in the CreateAgent field `mcp_servers`, which allows at most 20 entries, each with a unique name:

```json
"mcp_servers": [
  { "type": "url", "name": "github", "url": "https://api.githubcopilot.com/mcp/" }
]
```

Credentials live in vaults, which hold MCP auth and environment variables. A vault is attached in the CreateSession body through the optional `vault_ids` array:

```json
{
  "agent": "agent_abc123",
  "environment_id": "env_abc123",
  "vault_ids": ["vlt_abc123"]
}
```

Since `vault_ids` is a session field, the tool can reuse one agent and pass the matching vault ID when it opens each studio's session.